What a customer pushed back on during a sales call is often the most useful field to pull from the transcript, and a person who gets named without having been on the call is usually a decision-maker. Both claims come from the guide to standing mode, the scheduled sweep of the crm-autopilot skill in Anthropic's small-business plugin, where they explain the "Objection" and "Other people" fields.